**My coordinator already has a roster in `subagents.predefined_agents`, plus some workflow agents. Which of the two lists does the advisor belong in?**

Neither. In Claude Managed Agents (beta), the advisor, a model that the primary thread consults mid-turn for strategic guidance, is never an entry in `subagents.predefined_agents` or in `workflows.predefined_agents`. It has its own member, `advisor`, directly inside the `multiagent` block:

```json
"advisor": {"type": "enabled", "model": "claude-opus-5-6"}
```

Leave your roster of subagents as it is and add that member next to it, since the two work together. The roster is also optional from the advisor's point of view: an agent with no subagents at all can have one, so you can drop the roster later and keep the advisor.